**Q: I'm new to this. If our security controls for AI agents are in place, what are governance policies supposed to add?**

A: They do a different job. Anthropic's "Zero Trust for AI agents" guide separates the two: technical controls enforce security, while governance policies determine when and how your organization uses AI. Having controls in place doesn't settle those usage questions. Policies you already have may not settle them either. The guide says many organizations discover during incidents that their existing policies provide inadequate guidance for agentic systems, so the gap often shows up only once something has gone wrong.